**The Developer menu and `developerModeEnabled` in Claude Desktop on 3P**

The **Developer** menu offers a way to reopen Claude Desktop's in-app configuration window for third-party inference: choose **Developer → Configure Third-Party Inference…**. If the menu is gone, select **Help → Troubleshooting → Enable Developer Mode** again, and Developer Mode then stays on. This does not work when the configuration sets `developerModeEnabled` to `false`. In that case, Claude Desktop shows neither the **Developer** menu nor the **Enable Developer Mode** item.